**Q: My generated apps keep ending up with a flat single-color backdrop. What does Anthropic's frontend guide from the long-horizon agent demo suggest doing instead?**

Look at the `<use_creative_backgrounds>` block of `prompts/FRONTEND_AESTHETICS_GUIDE.md` in the archived repository `anthropics/riv2025-long-horizon-coding-agent-demo`. Where relevant, it tells Claude to create distinctive backgrounds that establish atmosphere, avoiding plain solid colors in favor of designed, contextually appropriate ones. Five core techniques are listed:

- Animated CSS gradients
- Layered pseudo-elements for depth
- Geometric patterns using CSS Grid
- SVG patterns for scalable textures
- Parallax effects with fixed positioning

The instruction opens with the words "Where relevant," so the guide does not demand such a background in every case.